**Q: Building a credential update for Claude Managed Agents in Java. Access token goes on `BetaManagedAgentsMcpOAuthUpdateParams`, fine. Is the refresh token set right beside it?**

It sits one level deeper. Rotating an MCP OAuth credential in a vault (the beta store for MCP server credentials) uses three nested builders. The innermost, `BetaManagedAgentsMcpOAuthRefreshUpdateParams`, holds `refreshToken`. That object goes into `.refresh(...)` on `BetaManagedAgentsMcpOAuthUpdateParams`, and the result goes into `.auth(...)` on `CredentialUpdateParams`. Splitting them into variables makes the layers visible:

```java
var refresh = BetaManagedAgentsMcpOAuthRefreshUpdateParams.builder()
    .refreshToken("xoxe-1-new-...")
    .build();

var auth = BetaManagedAgentsMcpOAuthUpdateParams.builder()
    .accessToken("xoxp-new-...")
    .expiresAt(OffsetDateTime.parse("2026-05-15T00:00:00Z"))
    .refresh(refresh)
    .build();

client.beta().vaults().credentials().update(credential.id(),
    CredentialUpdateParams.builder()
        .vaultId(vault.id())
        .auth(auth)
        .build());
```

The access token and its expiry belong to the middle layer, next to the `.refresh(...)` call.